To avoid surprises, the developer of a podcast show-notes service wrote a weekly check that compares the model IDs in her code with Anthropic's retirement dates. She assumes that a passing check means her requests will keep working after upgrades.

The check misses half of the picture. Along with models, Anthropic occasionally deprecates Claude API request parameters, the individual settings sent in a request, when they no longer apply to current models. A deprecated parameter can break a request in two ways. A new model can reject it, or a new API version can remove it for every model.

`temperature`, `top_p` and `top_k` show both paths. Claude 4.7 and later models and Claude Mythos Preview return a 400 error for non-default values on earlier API versions, and API version `2026-10-21` removes all three. Her check should also cover parameters whenever she changes the model or the API version.